Someone who thinks they're talking to Claude in a Slack channel may still be told that their account "doesn't have access in this organization yet", a message Claude Tag sends when a seat doesn't qualify for one-to-one DMs. The explanation can be that the conversation is really a DM. Two Slack surfaces are treated as DMs without resembling one: Slack's assistant panel and the **Messages** tab of the Claude app.